`sandbox.network.allowUnixSockets` is a key in a user's Claude Code settings file that, on macOS, lists socket paths a sandboxed command may use in Claude Desktop Code sessions on Claude for Government. Without it, a command that talks to a local agent through a socket, such as git signing a commit with an SSH agent or a hardware-backed key manager, cannot reach that agent. Listing the path keeps the command sandboxed, but every sandboxed command in that user's Code sessions can then ask the agent to sign or authenticate.